In Claude Managed Agents, `"end_turn"` in `stop_reason.type` is not proof of a normal finish. The `session.status_idle` event, which closes a turn when the session goes idle, can show that same value after a safety classifier refused the turn. To separate the cases, also read `stop_details.type` on the event and treat `"refusal"` there as a refusal. This applies to all models in the Managed Agents beta for streaming refusals on the Claude API and Claude Platform on AWS.